**When an untouched "Off" isn't a saved choice in Claude Desktop**

A Remote Control dropdown or switch in Claude Desktop that already reads **Off** or **Only start new sessions** isn't a saved choice if you have never changed either control. Keeping new Claude Code sessions from connecting to your other devices then takes an edit to `~/.claude/settings.json`. Normally you set `remoteControlAtStartup` to `false` there, which affects automatic connection of terminal sessions too. If managed settings set `remoteControlAtStartup` to `true`, use this key instead:

```json
{
  "disableRemoteControl": true
}
```

With `disableRemoteControl`, a session already connected at save time can remain connected until you turn Remote Control off for it.